Participants in Anthropic's Agent Battle Minecraft workshop have just three variables to export after cloning the repo:

```bash
export ANTHROPIC_API_KEY="sk-ant-..."
export PARTICIPANT="<your-unique-name>"
export MINECRAFT_EULA=accept
```

The rest arrives with the clone because the host has already filled in the event's shared settings and pushed them. Those settings are `EVENT_URL`, the address of the event server, `LEADERBOARD_KEY`, and `MC_SEED`, an arbitrary number that is identical for all players. The host commits them to the public `cwc-workshops/agent-battle` repo in a file named `.env.event`.